A consultant advises a company that answers calls on behalf of many different brands. Her client's worry is that one general-purpose assistant will not know each brand's own material, and she looks for an example of how a similar provider approached this.

Humach, a customer experience solutions provider, addressed it with a Custom Language Model (CLM) framework. According to the Claude customer case study on Humach, Innovative Solutions, an AWS Premier Tier Services partner, collaborated with Humach to develop the framework for two kinds of interactions: Humach-specific and customer-specific. The solution is powered by Claude in Amazon Bedrock, and it integrates various AI functions into Humach's mAI Pilot platform. Within that platform, CLMs process and index client-specific content, creating tailored knowledge bases that both digital agents and human agents use.